A domain dispute, an unregistered mark and a question of pre-registration timing each point to a different US provision when a cease-and-desist letter is being drafted. They correspond, in that order, to Anti-Cybersquatting (15 U.S.C. §1125(d)), §43(a) and §504(c). When the matter is not a US one, Claude is instead instructed to flag the forum and to mention that a foreign associate may need to review the draft. Anthropic's claude-for-legal repository records these as the jurisdiction-specific hooks of the ip-legal plugin's `cease-desist` skill.